Customers of a knitting-pattern generator order at all hours, so its sole developer won't take the stack down just to see whether last night's database copy is sound. She runs self-hosted Claude Managed Agents on Docker Compose.

She can leave the stack up. From its Compose directory, one command creates a second database and loads the backup into it:

```bash
docker compose exec -T postgres sh -c 'psql -U "$POSTGRES_USER" -d postgres \
    -c "DROP DATABASE IF EXISTS ${POSTGRES_DB}_restored" -c "CREATE DATABASE ${POSTGRES_DB}_restored"' \
  && age -d -i cma-backup.agekey cma_server-<old-version>.dump.age \
 | docker compose exec -T postgres sh -c 'pg_restore -U "$POSTGRES_USER" -d "${POSTGRES_DB}_restored" --no-owner --exit-on-error'
```

Only the two file names change, to the paths of her backup key and backup. The test passes when `DROP DATABASE` and `CREATE DATABASE` print with no error after them. She drops the second database afterward and never starts a server on it.